Priya runs IT for a forty-person game studio. She emailed the team a list of Claude Code settings to paste into their own config, and within a week half of the developers had changed them back or replaced them in a project file.

Claude Code managed settings solve this. They are the settings an organization deploys to every developer's machine, and Claude Code applies them above every other level. A value in a user, project, or local settings file cannot override them, and neither can a value passed with `--settings`.

One exception matters to Priya: for a few security-sensitive settings, a stricter value from a lower level still counts. Outside those cases, the value she deploys is the one that applies. The quickest way for her to start is a `managed-settings.json` file placed on each machine.